**Exporting part of a post-closing tracker**

To get only the consents of one deal as a CSV, three arguments are needed alongside `--export`: a format, a part of the tracker and a deal code.

```
/corporate-legal:integration-management --export --format csv --section consents --deal [code]
```

The other format is `table`, and the other parts that can be chosen are `contracts`, `workplan` or `all`. The `--deal` argument names the deal. This syntax belongs to `integration-management`, the post-closing M&A tracker in the corporate-legal plugin that Anthropic publishes in claude-for-legal.